Splitting the cost after dinner, getting paid back by a friend, and arranging a payment that recurs monthly are small, routine money tasks among acquaintances. These are the uses that the Claude marketplace listing for Versine names when describing its plugin, which lets Claude handle everyday money with the people a user knows.